Show planners at a planetarium rely on Claude to search a star-show asset server. The deployment behind it was pinned to one version long ago, and now it refuses to connect with `is below minimum supported version`.

The message appears in the tunnel client's log of a Claude Enterprise MCP tunnel and means that the client is too old. Which upgrade to follow depends on the tunnel:

- **A research preview tunnel on a release before 3.0.0:** follow the upgrade from research preview.
- **Any other case:** upgrade to the latest release.

An Owner can tell which kind it is on the tunnel's page under **Organization settings > Tunnels** in claude.ai. A research preview tunnel shows a **Beta** badge or **Beta token**, or has no **Connect tokens** section.